On a Thursday afternoon, a law student in an immigration clinic realizes she meets her supervising professor tomorrow and also owes her client some news. She has the legal-clinic plugin from Anthropic's anthropics/claude-for-legal repository and wants to know what to type.

She needs the plugin's `status` skill, which is meant for clinic students who have to update a client, brief the professor or prepare a court status report. The audience is given as an argument. For the client letter she runs:

```
/legal-clinic:status client
```

For the professor's briefing she runs:

```
/legal-clinic:status internal
```

If a status report for the court is needed later, the third form is:

```
/legal-clinic:status court
```

Those three words, `client`, `internal` and `court`, are the audiences that the skill accepts. Each yields a draft that the student works through, subject to the clinic's supervision model.